**A coworker told me the Claude Code command that hands a session to Claude Desktop is Mac-only. I use an Ubuntu laptop and an ARM Windows tablet. Am I out of luck?**

Your coworker is mistaken. The `/desktop` command, which moves a Claude Code CLI session into Claude Desktop, works on macOS, Windows, and Linux outside WSL.

Both of your devices have conditions. On ARM64 Windows, you need Claude Code v2.1.334 or later. On Linux, you need Claude Code v2.1.335 or later and a graphical desktop. The command also isn't available on Linux in Docker, over SSH, or in a background session. Claude Desktop for Linux is in beta. If you sign in with a Claude Console account or API key, separate version requirements apply as well.